**Q: I'm putting together an integration that files support cases in Salesforce. Do I have to come up with the case number myself, and what else lives on the record?**

You don't supply it: the `salesforce-api` skill reference in the `anthropics/claude-tag-plugins` repository marks `CaseNumber` as auto-generated. The other common fields on the `Case` sObject, Salesforce's term for a record type, are `Subject`, `Description`, `Status`, `Priority`, `Origin`, `Type`, `Reason`, `AccountId`, `ContactId`, `OwnerId`, `IsClosed` and `IsEscalated`. A case is created like any other record, with `POST /sobjects/{type}` and a field map as the body, and the response has the shape `{id, success, errors}`. To see which `Case` fields are `createable`, check `GET /sobjects/{type}/describe`, which returns that attribute in `fields[]`.